**Q: We run the Commercial Counsel Plugin with matter workspaces on. Which files does escalation-flagger read and write, and can it look into other matters?**

With matter workspaces enabled, the escalation-flagger skill in anthropics/claude-for-legal has Claude load the active matter's `matter.md`, which supplies matter-specific context and overrides. Outputs are written to that matter's folder:

```
~/.claude/plugins/config/claude-for-legal/commercial-legal/matters/<matter-slug>/
```

Access to other matters depends on one setting. The skill tells Claude never to read another matter's files unless `Cross-matter context` is `on`. Whether workspaces are enabled at all is recorded under `## Matter workspaces` in the practice-level CLAUDE.md.